**Connecting the MCP Inspector to a server at a URL**

An MCP server that is reached over HTTP or SSE is identified to the MCP Inspector by address and transport, not by a command line to spawn. For a Streamable HTTP server that also expects a tenant header, the launch looks like this:

```bash
mcp-inspector --server-url https://api.example.com/mcp --transport http \
  --header "X-Tenant: acme"
```

An SSE server takes `sse` in place of `http` as the `--transport` value. The URL belongs to `--server-url`, and `--header` can be dropped when no extra header is needed.